Marta runs the agents that draft release notes for her team, and last month one of them was allowed to reach an outside service it no longer needs. She wants that permission gone. Her setup follows the openshell-policy reference in Anthropic's `anthropics/claude-quickstarts` repository (`managed-agents/self-hosted-sandboxes/openshell-policy`), which runs Claude Managed Agents sessions in NVIDIA OpenShell sandboxes with one profile per kind of agent.

Taking access back means two edits in the profile's directory. She deletes the rule from `policy.yaml`, the profile's starting grants, and adds the rule's destination to `revoked.txt` beside it, one `host:port` per line. Both files are in git, so the change is a commit like any other.

The commit does not reach sandboxes that already exist. Any sandbox holding the rule keeps it until it is replaced, so Marta also stops the sessions running in those sandboxes.